**Q: If I turn on fast mode in Claude Code today, will I have to turn it on again tomorrow? I'm on the Anthropic API.**

Usually not. By default on the Anthropic API, fast mode (the faster, more expensive per-token configuration) that you enable in an interactive session carries over to later sessions on a supported model, such as Opus 5.5. Fable 5.2 is stricter: fast mode persists there only if you turned it on while you were using Fable 5.2.

If you prefer that it never carry over, you can configure per-session opt-in, which makes fast mode reset with each session so that you enable it again with `/fast` when you want it.